**To save time, can I swap the Claude model, lower the effort and trim the prompt in one eval round?**

Keep them in separate rounds. In a cost-reduction search, each round should move exactly one lever, meaning one axis such as the model, the effort setting or the prompt, and run against a frozen arm that stays unchanged. The reason is attribution. Suppose you change all three at once and cost falls while quality dips: you cannot say which change saved the money or which one hurt the score. With a single axis moving per round, both wins and regressions trace back to the lever you touched, and you know what to keep and what to revert.